Carts, checkouts, orders and gift plans all require a Supraise account, while product search does not. Someone who just wants Claude to look up an item at retailers such as Target or Best Buy can do so with no account at all. These are the account rules for the Claude marketplace plugin called Shopping by Supraise.